An admin portal at a regional bank has a text box where team leads paste the link to their plugin collection. One lead pastes the address of a branch page, ending in `/tree/main`, and the check fails with `400`.

The portal calls `POST /v1/organizations/plugin_marketplaces/validate_repository` in the Plugins API, which Claude Enterprise organizations use to preview what synchronizing a plugin marketplace would do. Its `repository_url` must look like `https://github.com/{owner}/{repo}`, optionally ending in `.git`. The endpoint answers `400` when the URL is absent, exceeds 2,048 characters, embeds credentials, points at another host, has a longer path, or uses a port besides 443 or 80. A body that is not a JSON object, or that holds any extra field, is refused too. The branch belongs in `ref`, as this Python call shows:

```python
import anthropic

client = anthropic.Anthropic()

report = client.organization.plugin_marketplaces.validate_repository(
    repository_url="https://github.com/example-org/claude-plugins",
    ref="main",
)
```